Every question sent to a board-game rules assistant includes the same 200,000-token rulebook, so its developer pays to send identical text again and again. On Claude Fable 5 (`claude-fable-5`), at the base input price of $10 per million tokens (MTok), each pass over the rulebook costs $2.

Prompt caching fits here: the repeated text is written to a cache and later read from it. On Claude Fable 5 the rates are:

| Operation | Price | 200,000 tokens |
| :-- | :-- | :-- |
| 5-minute cache write | $12.50 / MTok | $2.50 |
| 1-hour cache write | $20 / MTok | $4.00 |
| Cache read | $1 / MTok | $0.20 |

Both writes cost more than plain input, and the saving comes from reads. A read is 10% of Claude Fable 5's base input price, but that percentage differs by model and should not be reused for others.